**Q: Server-side Claude API integration. Workload Identity Federation or a key? Give me one test.**

Check whether the host gives your code a signed token saying what the workload is. If it does, use Workload Identity Federation (WIF), which lets code in CI, on a server, or in a cluster call the Claude API with short-lived tokens and leaves no key to create, copy, or rotate. The service that issues the signed token is called an identity provider; GitHub Actions, AWS, Google Cloud, and Kubernetes are examples. If the host gives your code no such token, WIF has nothing to work from, so use a Developer API key, a secret that you create and send with each request.